**Q: I'm new to running multiple Claude Code sessions. Claude tried to message another session and got "Refusing to send". Is something broken?**

Probably not. Each session receives messages from your other sessions on the machine through an inbox socket. Before writing a cross-session message, Claude Code verifies that the target's socket is the endpoint the message was addressed to. If a check fails, it stops the send, and the target gets nothing. For a message Claude sends, the refusal shows up in the sending session's tool result:

```text
Failed to send to api-worker: Refusing to send: reply target is a symlink
```

The words after `Refusing to send:` name the failed check. Usually you don't need to act: the check prevents delivery to anything other than the session that was addressed.